**Edge-case discovery with Claude Code**

Asking Claude Code to identify edge cases you might have missed is a way to improve test coverage. Claude Code can analyze your code paths and suggest tests in three areas that are often overlooked: error conditions, boundary values and unexpected inputs. A request such as "add test cases for edge conditions in the notification service" turns this kind of analysis into actual tests.